**Side by side: two retry policies in the Anthropic Go SDK**

Not every method in the Go SDK reacts to a failure in the same way. The table compares an ordinary method with a restricted create method, meaning one whose retries are narrowed to avoid duplicate resources. The example used here, `client.Beta.Agents.New()`, is in the client's `Beta` namespace.

| Failure | `client.Messages.New()` | `client.Beta.Agents.New()` |
|---|---|---|
| 429 Too Many Requests | Retried | Retried |
| SDK can't connect, request never sent | Retried | Retried |
| 5xx server error | Retried | Returned |
| Timeout or dropped connection after sending | Retried | Returned |
| Another error carrying `x-should-retry: true` | Retried | Returned |

The two rows where the create method retries share one property: the API has not processed the request, so another try cannot produce a second resource. After a server error, or a drop or timeout that follows sending, the resource might already have been created. The SDK hands the error back even when the header asks for a retry, and the caller should check whether the resource exists before invoking the method again.

Retries also draw on a shared time budget. A context's timeout keeps running when a request is retried, so the 5 minutes below cover every attempt together, and the option after the params caps each one at 20 seconds:

```go
ctx, cancel := context.WithTimeout(context.Background(), 5*time.Minute)
defer cancel()
message, err := client.Messages.New(ctx, anthropic.MessageNewParams{
	Model:     anthropic.ModelClaudeOpus5_6,
	MaxTokens: 1024,
	Messages: []anthropic.MessageParam{
		anthropic.NewUserMessage(anthropic.NewTextBlock("What is a quaternion?")),
	},
}, option.WithRequestTimeout(20*time.Second))
```